# Glossary: terms a newcomer meets in the Anthropic Python SDK

**Platform client class.** A class for reaching Claude through a cloud provider. Six exist, and all of them ship in the base `anthropic` package, so the import path never changes:

```python
from anthropic import AnthropicVertex
from anthropic import AnthropicFoundry
```

**pip extra.** The bracketed suffix in a command such as `pip install "anthropic[vertex]"`. An extra does not deliver the class, which is already present. It installs the additional dependencies that the class needs. `AnthropicFoundry`, for Microsoft Foundry, has no extra at all.

**`bedrock-mantle`.** An Amazon Bedrock endpoint. Code that targets it uses `AnthropicBedrockMantle`.

**`bedrock-runtime`.** Another Amazon Bedrock endpoint. Code that uses the `InvokeModel` API on this endpoint takes `AnthropicBedrock`. Both Bedrock classes rely on `anthropic[bedrock]`, so the endpoint, rather than the install command, tells them apart.

**Beta feature.** New Claude API functionality offered so that developers can try it and send early feedback.

**`beta` property.** The attribute of the client under which most beta API features are reached, as in `client.beta.messages.create(...)`. The word "most" matters, since the property is not described as covering every beta feature. Enabling a particular feature also requires its beta header in the `betas` field.

**Extra field.** A property in an API response that the SDK does not document. Responses are Pydantic models, and such a property can be read as an ordinary attribute, for example `response.unknown_prop`.

**`model_extra`.** The attribute that gathers every extra field of a response into one dict: `response.model_extra`.